# Troubleshooting: messages in Anthropic-hosted Claude Code cloud sessions

In an Anthropic-hosted environment, a Claude Code cloud session sends GitHub operations through a GitHub proxy and outbound internet traffic through a security proxy. Match the message to an entry below.

**`CONNECT tunnel failed, response 403` (curl) or `net::ERR_TUNNEL_CONNECTION_FAILED` (Chrome).** Check that the environment's network access allows the host.

**`handshake failure` from a preinstalled tool such as `curl`.** The remote server might offer only outdated encryption. Ask whoever runs it to check and update it.

**`unrecognized import path` or `The egress proxy does not look this Go module up`.** With **Limited** network access, `go get` can fail on a less common host such as `go.example.com/mylib`. Add the host to **Allowed domains** and to `GOPRIVATE`. Use trusted hosts only, since Go skips `sum.golang.org` verification for them.

**A 403 that starts with `GitHub access to` and contains `is not enabled for this session`.** The GitHub proxy serves API requests for repositories attached to the session, and this repository isn't attached. Source archives from `github.com/{owner}/{repo}/archive/` or `codeload.github.com` URLs return the same 403 for an unattached repository, public ones included.

**A 403 that starts with `GitHub GraphQL is not available from Claude Code sessions`.** The proxy rejects GitHub's GraphQL endpoint, and with it the `gh` subcommands that use GraphQL, such as `gh pr` and `gh issue`. The message names the REST fallback, `gh api repos/{owner}/{repo}/...`.

**`AWS_ACCESS_KEY_ID` or another AWS or Google Cloud variable holds `proxy-injected`.** The session set that value as a placeholder. To supply real credentials, add network secrets to the environment.